Difficulty headroom is the room an evaluation suite (an eval) leaves for scores to rise above the baseline, and Claude Platform's eval health checklist checks it by looking at the spread of existing results. When the baseline already scores about 95% or higher, the eval cannot discriminate at the top. A hillclimb, meaning repeated rounds of changing a prompt or configuration to improve eval results, will then mostly move cost or latency. That outcome is useful, but it should be stated in advance.